S&P - Deterministic Retrieval, Kensho's Claude marketplace plugin for S&P Global data, works through defined parameters and structured queries. According to its listing, this approach returns results that are fast, predictable and cited. The listing also says that customers keep full control over three things: orchestration, tool selection and execution.